**I came across the Pmitz plugin and it says "Verified." I took that to mean Anthropic built it in-house. Have I got that right?**

No, the Pmitz plugin for Claude is made by Terpomo Software. "Verified" is its developer tier in the Claude Marketplace, and the label is about the developer: Verified plugins come from developers whose identity Anthropic has verified. For Pmitz, the tier tells you that Anthropic has verified who the developer is, while the plugin remains Terpomo Software's work. The Marketplace files it under two categories, Engineering and APIs.